Lucia coordinates volunteers for a food bank. She has read through the list of file types that Claude understands, which covers documents, spreadsheets, presentations, images, data files, notebooks and code, and some of the material she wants help with isn't sitting in files like those. She asks whether that list is the limit.

It isn't. Anthropic's Claude product overview page ends its file list by saying that users can also use Connectors to view additional files. Connectors are the links through which Claude connects with many tools, databases and applications. For Lucia, the next step is to visit the Connectors page and check whether the service that holds her material is available. If it is listed, a connector is the route the overview page describes for viewing files beyond the types Claude understands directly.